Detecting errors and collecting ideas for wider or more personal coverage were the jobs of the first readers of a weekly sales briefing at Anthropic. Those readers were only a handful of account executives, picked because the marketing team knew they would put time into feedback. The briefing was the digest that field marketer Adam Ward built with Claude Code, and on August 24, 2026 he cited the pilot when advising others to begin with a small, committed group.